Felix ships a mobile banking app whose features sit behind on-off switches. During an incident he wants a careful, gradual rollout written out for him, but he does not want software flipping those switches by itself.

For teams that use feature flags, Anthropic's On-Call Kit has Claude propose a ready-to-execute canary ramp plan. The plan names the flag, the percentage steps, the hold time at each step, and the single metric that aborts the ramp. The kit never touches a flag; it writes the plan a human runs. Felix cross-examines the proposal, chooses, and deploys, or approves a gated action.

Verification comes after the fix, in a stage the kit calls "Watch it land": Claude polls the affected metrics until they reach baseline and then posts confirmation.